**Which image sources survive `organization_media_urls_disabled`?**

*Got this error code from the Claude Messages API. Do I have to wait for an admin, or can I ship a fix myself?*

You can fix it in code. The error means two things are true: your organization has **Allow images and PDFs by URL** switched off, and the failing request contained an image or PDF whose source type is `url`. The setting doesn't touch base64-encoded or `file_id` sources, so embed the bytes or upload through the Files API and reference the returned `file_id`. A base64 image block in Python, where `image_data` holds the encoded file:

```python
{
    "type": "image",
    "source": {
        "type": "base64",
        "media_type": "image/png",
        "data": image_data,
    },
}
```